`/runbook` is the slash command that invokes the runbook skill in Anthropic's Operations plugin, part of the anthropics/knowledge-work-plugins repository. The command is followed by an argument naming the process or task to be documented. The skill file gives its usage as:

```
/runbook $ARGUMENTS
```

The front matter of the same file describes the expected argument with this hint:

```
argument-hint: "<process or task name>"
```